Survivorship bias and incorrect aggregation are two examples of issues that an analyst would want to find before results reach stakeholders. The Data plugin for Claude includes pre-delivery validation aimed at catching problems of this kind, according to its marketplace listing. The command that performs this quality assurance (QA) pass on an analysis before sharing is `/validate`.